**Q: I've run CI for years and I never trust a green pipeline that ran fewer tests than usual. Does Anthropic's On-Call Kit share that view?**

It does. The ONCALL.md template includes a worked paging example for a fictional webshop CI team, with an instruction to replace every value. One row pages when the executed-test count drops >10% versus the last good build, sustained for 1 build, and is never exempt: "a green pipeline running fewer tests is a coverage incident, not a quiet day."

A second principle appears in the merge-queue row, whose merge-wave exemption needs >30 commits/hr and a latest trunk build that finished green. Absence of failures counts only on a finished build, because "an unfinished green build proves nothing."